**Clauses that need judgment**

Whether an ad carries a responsible-drinking message, depicts someone who appears under 25, claims guaranteed winnings, or shows credit terms is a matter of judgment. When the made-up ad policy in the Claude Cookbook content moderation guide was compiled in its sample run, Claude handled these cases by defining new fields, each paired with a `judge` instruction: `responsible_drinking_message_present`, `depicted_person_apparent_under_25`, `guaranteed_winnings_or_risk_free_bet_claim` and `credit_terms_shown`, among others. The guide calls these derived fields, stored under `derived_fields`, and its rules carry no compliance authority.